Someone weighing the risks attached to a vendor, a project, a process or a decision is in the situation that one skill of Anthropic's Operations plugin is written for. Asking "what could go wrong" or "what are the risks" is meant to invoke it, as is mentioning a "risk register" or a "risk assessment". Those phrases and that situation are the triggers listed for the risk-assessment skill in the anthropics/knowledge-work-plugins repository.